Every morning Kenji, a support lead, types the same long request into Claude Code, and he would like teammates to run it with one short shortcut plus a ticket number. What he needs is a slash command, and the command-development skill in Anthropic's plugin-dev toolkit is meant for creating slash commands, defining command arguments and organizing plugin commands. It explains slash command structure and the markdown format. It describes the YAML frontmatter fields `description`, `argument-hint` and `allowed-tools`. Dynamic arguments and file references are covered too, which matters for the ticket number, as is bash execution for context. Once Kenji's plugin holds several commands, the skill's material on command organization and namespacing applies.